Sam, a marketing consultant, keeps a Claude project for one client and wants every chat in it to draw on the client's brand guide, which is stored in Google Drive. The Google Drive connector can add that document to the project knowledge, the material Claude can access when chatting in that project. Sam opens the project, finds the Files section, clicks the "+" button, and selects "Drive." Then Sam searches the recently accessed documents or pastes the guide's URL, and the document is added. If the Drive option turns out to be disabled, the project's sharing status explains it: adding Google Drive files to a project works only in private projects and is turned off for shared projects.